**Hi, first time doing anything with audio in Python. I ran the ElevenLabs voice assistant from Anthropic's cookbooks repo and got `OSError: [Errno -9999] Unanticipated host error`. What does it want from me?**

Microphone permission is the thing to check. The ElevenLabs <> Claude cookbook files that error, along with a microphone that is not accessible, under microphone permissions.

On macOS, go to System Preferences → Security & Privacy → Privacy → Microphone and enable Terminal, or your Python IDE if you run the script from there. On Windows, open Settings → Privacy → Microphone and enable microphone access for Python/Terminal.